**Git authentication error when Claude clones another repository in a self-hosted session**

When a Claude Code session in a self-hosted environment (public beta for Team and Enterprise plans) hits a git authentication error while fetching an extra repository, check when that repository joined the session. Repositories chosen at session creation are cloned by the runner or by the `checkout` hook. One added later falls to Claude, which runs `git clone` over HTTPS. That command fails if the host has nothing able to read the repository and the runner, the process hosting the session in your network, wasn't started with `--use-anthropic-git-proxy`.